Three addresses, three failures: a developer at a small animation studio tried `localhost`, then an office machine behind the internet provider's shared address range, then an ngrok link. None of them let Anthropic call her Claude approval service.

Each failure matches a rule of Inference hooks, the feature for Claude Enterprise organizations only in which Anthropic asks an AI security server (an HTTPS service the organization runs) to allow or deny requests.

- A URL whose host is `localhost` or an IPv6 address is refused.
- Private, loopback, and carrier-grade NAT ranges are refused at connect time.
- ngrok and similar reverse-tunnel services are unsupported, because Anthropic's network policy blocks them.

The fix is to host the server on a domain the studio controls, at an `https://` URL on port 443 with a publicly routable IPv4 address.